To know what its agent does to shared repair notes, an elevator-maintenance startup wrapped every write in code that appends "added", "edited" or "removed" to a separate log table. The developer has to update that wrapper each time a new write path appears.

Claude Managed Agents already records this for a memory store, the workspace-scoped memory that persists across sessions. Each mutation produces a memory version: an immutable snapshot whose ID starts with `memver_`. Its `operation` field holds one of three values, `created`, `modified` or `deleted`, which map directly onto the startup's three labels.

```http
GET /v1/memory_stores/{memory_store_id}/memory_versions
anthropic-version: 2026-10-21
anthropic-beta: agent-memory-2026-07-22
x-api-key: <key>
```

Memory stores are in beta. Their requests carry `agent-memory-2026-07-22`, and a request that also sends `managed-agents-2026-04-01` gets a 400.